A warning that Zoom cloud storage is full reaches a Zoom Meeting SDK app on Windows through `onCloudRecordingStorageFull(time_t gracePeriodDate)`. A host who is asked to start cloud recording hears about it in `onStartCloudRecordingRequested(IRequestStartCloudRecordingHandler*)`, and the reply to a cloud recording permission request comes in `onRequestCloudRecordingResponse(RequestStartCloudRecordingStatus)`. The partner-built Zoom plugin's local recording example overrides all three, which belong to `IMeetingRecordingCtrlEvent`.

```cpp
void MeetingRecordingCtrlEventListener::onCloudRecordingStorageFull(time_t gracePeriodDate) {
    std::cerr << "Cloud recording storage full!" << std::endl;
}
```